**Comparison: which Compliance API signal reports which change to a remote session**

A remote session in a Claude Enterprise organization, such as a Cowork session in the cloud, can change in several ways, and no single Compliance API signal reports them all.

| What changed | Where to look |
| --- | --- |
| New transcript activity | Poll `GET /v1/compliance/apps/sessions/remote` with `order_by=updated_at` and `updated_at.gte` or `updated_at.gt` |
| A tag on the session | `ccr_session_tags_updated` in the Activity Feed |
| A tag on a session that a chat continues in | `claude_chat_tags_updated` in the Activity Feed |
| Status, or a deletion | A periodic listing of every session in the default order |

**The activity poll** follows one complete default-order listing. It returns sessions active since the time you pass, least recently active first, and may add some that were last active just before it. Because `updated_at` tracks the latest transcript activity, the poll can miss a tag edit, and it does not report status changes or deletions. In rare cases the activity time is stored late or not at all, and the poll skips that activity silently. The periodic full listing covers that gap too, and fetching a transcript works regardless of that time.

**The tag activity** names only the IDs of the tag keys that changed, never the key's text or the value. It is not recorded when a session moves into or out of a project.

**The current tags** of one session are in `session.tags` of the response from `GET /v1/compliance/apps/sessions/remote/{session_id}/messages`. That response always shows `claude_project_id` as `null`. When its `tags` object is `{}`, consult the list endpoint to learn whether the session sits in a project.